**Q: Can compaction rescue a transcript that's already bigger than the model's context window? I assumed that was the whole point of it.**

It can't. With on-demand compaction on the Claude API (beta header `compact-2026-09-04`), you send the conversation as it stands along with `compaction: {"type": "summarize"}`, and that conversation has to fit within the model's context window, the amount of text the model can take in at once.

Treat compaction as something to do ahead of the limit. Choose a token threshold below the context window, estimate the size of the next request after each turn, and compact once the estimate crosses it. Adding `input_tokens` and `output_tokens` from the last response's `usage` gives that estimate; with prompt caching, include `cache_read_input_tokens` and `cache_creation_input_tokens` too.